Section 2 of the Claude Code Migration Kit's RULEBOOK.md template, "Constructs with no equivalent — one canonical mapping each," is a table that gives every source-language construct the target lacks exactly one translation. Its placeholder rows include mapping null or optional values to `Option<T>`. An implementer who invents a second mapping for a construct already in the table is violating a rule. A reviewer who comes across a construct that is not listed flags it for the table.